**A good signature doesn't prove you have the right Claude Desktop package**

Passing the signature check still leaves open which package you downloaded. Two fields settle it for the offline Linux package of Claude Desktop on third-party (3P). `Version` has to match the release you expect and carry the `+offline` ending. `Architecture` has to read `arm64` for Arm devices and `amd64` for x64 devices. The command that shows both fields is:

```bash
dpkg-deb -f claude-desktop-offline.deb Version Architecture
```